One shared client library at a language-learning company calls Claude on several clouds, and a beta feature switches on everywhere except through Amazon Bedrock's InvokeModel API. The library always sends beta names in a header.

The header is right for the Claude API, Claude Platform on AWS, Microsoft Foundry, Google Cloud and Claude in Amazon Bedrock (`bedrock-mantle` endpoints):

```
anthropic-beta: thinking-binding-controls-2026-08-01
```

InvokeModel reads beta names from the request body and not from a header. They go in the `anthropic_beta` array, one name per element:

```json
{"anthropic_beta": ["thinking-binding-controls-2026-08-01"]}
```

The library needs a branch for where the name is placed, but no table of renamed betas, because a beta has the same name on every platform that accepts it. Acceptance does vary, though: not every platform accepts every beta.